To see both context window and session usage at a glance, there is a dedicated usage button. To switch between sessions, spawn them or navigate from the keyboard, there are new shortcuts, all of which are listed when the user presses ⌘ + / or Ctrl + /. Anthropic added both to the Claude Code desktop app in its April 2026 redesign.